Tomás, a freelance web developer, opens Claude Code for a client project and his first prompt comes back with:

```text
Invalid API key · Fix external API key
```

He assumes Anthropic's servers turned his key down, which is only one of the possibilities. Claude Code shows this message in two cases. In the first, the API rejected a key supplied by the `ANTHROPIC_API_KEY` environment variable or by an `apiKeyHelper` script, the command Claude Code runs to fetch a key. In the second, Claude Code itself blocked a key from `ANTHROPIC_API_KEY` before sending it.

Tomás can tell the blocked case by extra text after `Fix external API key` describing an invalid `X-Api-Key` header value. Running `/status` shows him which credential source Claude Code is actually using, so he knows whether to inspect the variable or the script.